**Q: Auto-connect for Remote Control is off in my settings. Any way to enable it for just this session?**

Start Claude Code with the `--remote-control` flag:

```bash
claude --remote-control
```

The flag turns Remote Control on for that one session even when `remoteControlAtStartup` is `false`. That setting governs whether Claude Code connects Remote Control automatically as each interactive session starts, and `false` means Claude Code waits for the `/remote-control` command.

A different key, `disableRemoteControl`, does block the flag. When it is `true`, Claude Code refuses `--remote-control`, along with `claude remote-control`, auto-start, and the in-session toggle.